Requests to `www.google.com` and `*.gstatic.com` keep showing up from a publishing house's laptops, even though its Claude deployment runs on Amazon Bedrock. Farid, who looks after the proxy, traces them to the desktop app and wants to know why.

Those are icon fetches. Claude Desktop on third-party (3P) loads connector and site icons, and it uses sandboxed iframe pages to render artifact previews and MCP App widgets. Some of these requests go to third-party hosts rather than to Anthropic, and the two Google hosts in Farid's logs are examples.

One managed-configuration key covers the whole group: `disableNonessentialServices` set to `true`. Before he sets it, Farid should tell the editors what else it switches off, because the key stops the iframe pages for artifact previews and MCP App widgets along with the icons. It does not change how Bedrock handles conversation content.